The federal income tax estimate in the tax-season-organizer skill, part of Anthropic's Small Business plugin, shows three things: adjusted net income, the assumed tax bracket, and the resulting federal estimate. The bracket defaults to 22% and carries a note to confirm it with the accountant. The next section of the quarterly summary, total estimated annual liability, adds self-employment tax to federal income tax.